**`stop_reason: schema_enforcement_failed`**

In the Claude API, a `stop_reason` of `schema_enforcement_failed` means that Claude's reply didn't follow the JSON schema sent with a structured outputs request. The app has two suitable responses: try the request again once, or have a person handle it. Replies that miss the schema are possible on models later than Claude 5.5, whereas a finished reply from Claude Opus 5 (`claude-opus-5`) follows the schema.